A commercial real estate deal rests on several documents, among them rent rolls, T12 operating statements, offering memoranda, loan agreements and leases. The Claude marketplace lists a connector that reads all five of these types, with PDF, Excel and CSV given as the formats for the rent rolls and T12 statements. That connector is CREparser Deal Review.